# Choosing between your cloud provider and Claude Enterprise in Claude Desktop

An IT team that migrates Claude Desktop to Claude Enterprise may keep the cloud provider available. Only in that setup can you switch between the two. Find your situation below.

**You are signing in to Claude Enterprise for the first time.** Quit the app entirely, menu bar or system tray included, and start it again. Sign in on the same computer and operating system user account as before. If Claude starts as it used to, select **Log out** and then **Or sign in with Claude.ai** on the welcome screen, which restarts the app. Chats arrive as tasks, next to your sessions, projects, and scheduled tasks, and the originals stay untouched.

**You want the cloud provider.** Select **Log out** in the account menu, quit Claude, and open it again. Any start while logged out of Claude Enterprise lands on the cloud provider, which you may have to sign in to again. Your Claude Enterprise work waits for your return.

**You want Claude Enterprise again.** Select **Log out**, click **Or sign in with Claude.ai**, and sign in once Claude has restarted. What you made with the cloud provider comes over in different ways:

- Projects and scheduled tasks appear.
- Chats and sessions require **Import…** in **Settings > Privacy > Import**.
- **Notes from Cowork** require **Add to memory** on that page, repeated until the item disappears.

**You see a Remove button.** Leave it alone, whether it is on the home page banner or in **Settings > Privacy > Import**. Clicking it erases the migrated chats, sessions, and projects, and anything you added to them after the migration goes too.